An administrator reviewing a Linux or macOS machine that hosts Claude Desktop SSH sessions can find each installed piece in the login user's home directory. Plugins, skills, and MCP server values copied by Desktop land in `~/.claude/remote/plugins/`. The socket and log of Desktop's helper program, along with the token that Desktop presents to it, are in `~/.claude/remote/run/`. Each version of Claude Code is a single file in `~/.claude/remote/ccd-cli/`. Each version of the helper itself, named `server`, has its own folder in `~/.claude/remote/srv/`.